**Q: I've always assumed that if I tell a hotline how I'm really feeling, they'll phone my parents. Is that what happens with the helplines listed in Claude?**

Generally, no. Conversations with crisis helpline personnel are kept confidential, and a helpline usually won't contact your family or anyone else. The main exception is when a responder believes there is an immediate, serious safety risk. Even then, they'll typically try to work with you first.

The helplines that Claude displays are separate organizations from Anthropic, and their policies differ slightly from one another. It's fine to ask about confidentiality when you connect, before you say anything more. You can also stay anonymous, since there's no requirement to give your name or any identifying details.